**Where do a plugin's hooks execute? I assumed they ran on a server somewhere, not on my computer. Asking about Claude Desktop in Claude for Government.**

They run locally. In Claude Desktop for Claude for Government, a plugin's hooks execute on your own machine, at defined points during a session. Hooks are one of the capabilities a plugin can package, alongside skills, slash commands, and sub-agents.

To check what an installed plugin brings with it, open it under **Plugins**, where you can see what it provides and turn it off or remove it. For plugins you upload yourself, which Anthropic does not control, Claude Desktop displays a notice to install only ones you trust.